**Will trimming old messages still be safe after we upgrade?**

*To keep chats short, our backend rewrites early user turns before each Messages API call. Claude Sonnet 5.5 accepts that. We're planning the move to Claude Sonnet 5.6.*

Look at that logic before you switch. Whenever you send a thinking block back, the API verifies that everything before it is unchanged: the system prompt, the tools, and the earlier messages. Rewriting an early turn that precedes a thinking block changes that history. On Claude Sonnet 5.6, a Messages API request that fails the check returns a 400 error by default, with the wording "bound to a different conversation". An identical request might succeed on Claude Sonnet 5.5, so passing today tells you little. Find every place where your code edits earlier turns.